Checkly is a plugin listed in the Claude marketplace at claude.com/marketplace/plugins/checkly. Its listing describes it as "Checkly skills for creating, testing, and managing monitoring checks with AI coding agents." The plugin therefore covers three activities around monitoring checks, namely creating them, testing them and managing them, and it is intended for use with AI coding agents. The listing page carries an "Add to Claude" link.